Coach Lindqvist trains a dozen amateur rowers and uses a short prompt to get meal plans from Claude. For each athlete he supplies just four details: height, weight, goal and dietary restrictions. He has heard that marking off blocks of text helps with long documents, and he assumes four lines are too few to bother with.

Small inputs benefit too. XML tags, the angle-bracket labels that wrap a piece of a prompt, can improve clarity for Claude even when the inserted content is not massive. In a meal plan prompt, he can group the details together:

```
Create a meal plan for this athlete.

<athlete_information>
- Height: 182 cm
- Weight: 78 kg
- Goal: build endurance
- Dietary restrictions: vegetarian
</athlete_information>
```

The four values now appear as one labeled group describing the rower, set apart from the request above them.